Scott Wu is co-founder and CEO of Cognition, which Anthropic's Problem Solvers page describes as the team behind the first AI software engineer. He was world champion of competitive programming at 17, and the page says that for years he wondered whether AI would do what he could.